**Does the Etherscan connector for Claude only cover Ethereum mainnet? I assumed I'd need a separate connector for Base or Arbitrum.**

No, one connector handles them all. The Etherscan connector gives Claude read-only access to onchain data through the Etherscan API V2, and it covers 60+ EVM chains through a single endpoint. The networks named in its Claude marketplace listing are Ethereum, BNB Chain, Polygon, Arbitrum, Optimism and Base, followed by "and more." A question about a Base address and a question about an Arbitrum transaction therefore both go through the same connector and the same endpoint, and in both cases Claude is only reading data.